**Claude apps gateway: Web Search and the `code` policy settings**

The Claude apps gateway determines whether Claude Desktop on third-party (3P) gets Web Search through two things: its upstream provider and its settings. With Google Cloud's Agent Platform, Microsoft Foundry, or the Anthropic API as the upstream, Web Search works. The exception is a gateway policy that holds settings under `code`. A policy of that kind turns Web Search off in both the Claude tab and the Code tab.